Priority Tier output capacity is the number of output tokens per minute in an existing Claude API capacity commitment, part of the legacy service tiers feature. Output tokens count against it one for one. A single exception applies: when a request to a Claude 4.6 or later model uses US-only inference (`inference_geo: "us"`), each output token counts as 1.1 tokens. A 700-token reply thus takes 700 tokens of output capacity, or 770 under the exception.